**Q: A colleague told me there's a Code w/ Claude talk where someone from the Canva AI team covers cost, reliability and what they'd change in hindsight. Have I got that right, and who gives it?**

Yes, your colleague has it right. The Code w/ Claude 2026 session is titled "Inside Canva AI: Architecting an agentic system for tens of millions of users," and the speaker is Danny Wu, Head of AI Products. Wu walks through the architecture behind Canva AI, which the session description presents as a fully agentic, conversational platform leveraging Claude. His talk takes up the cost and reliability tradeoffs that come with serving tens of millions of users a month, along with what the team would do differently if it were building Canva AI from scratch today.